**Q: I'm new to the Claude Cookbooks. Where is the raw data behind the latency optimization notebook, and how is it organized?**

The data is in the `latency_optimization/results` folder of the anthropics/claude-cookbooks repository on GitHub, in three files. `sweep.jsonl` holds attempts run with prompt caching on across 33 settings. `baseline.jsonl` holds attempts under a single setting in which no request carried `cache_control`. `race.jsonl` is the final run behind the notebook's "Putting it all together" section, with 36 settings. All three runs covered 3 rounds.

The unit in these files is the task attempt: one line records one attempt at one task. Because an attempt can involve several model calls, fields such as `call_secs` hold one entry per call within that line.